Auditing a fitness coaching app, a contractor finds workout plans on Claude Opus 4.5 and meal tips on Claude Sonnet 4.5. Both end their Messages API requests with a prefill, a final `assistant` message that Claude continues.

On Anthropic-operated platforms, Claude Opus 4.5 is deprecated and Claude Sonnet 4.5 is retired. Every request to a retired model fails, so meal tips are already broken there. Partner-operated platforms set their own retirement schedules. The Model deprecations page gives dates and recommended replacements.

Neither model's recommended replacement accepts a prefill, so both features need rework. The requests must end with a `user` message. Structured outputs cover JSON that follows a schema, while the `system` field can describe another format or ask for a direct answer. A system prompt instruction doesn't guarantee how the response starts, so the code checks the text.